**From raw transcripts to themed findings in about 10 minutes**

A design team that has finished a round of user interviews is left with raw transcripts and needs something the team can read: themed findings with supporting quotes. Claude Cowork can produce that research findings doc from the transcripts. The workflow is taught in Claude Academy, as a roughly 10-minute, design-focused use case titled "Synthesize user interviews into findings."